Diego maintains a lecture-capture program and is about to add a slow disk write that runs each time a new image of a professor's shared screen comes in. Before doing that, he should know which thread his code runs on. According to the Zoom plugin's Video SDK screen-share guide for Windows, in `anthropics/knowledge-work-plugins`, processing of raw share frames delivered through the raw data pipe runs on the SDK thread, so that code must not block.

The guide places the note in the function that its example calls for every frame:

```cpp
static void ProcessShareFrame(YUVRawDataI420* frame) {
    // Your frame processing logic
    // Note: This runs on SDK thread - don't block!
}
```

The same guide suggests queuing frames for asynchronous processing, since share frames can be as large as 1080p or 4K. Diego can queue his writes instead of waiting on them here.